**How Claude Cowork combines internal files with live web data**

Many business analyses need two kinds of input at once: numbers that live in a company's own documents, and numbers published on the web. Claude Cowork handles both in a single conversation. It reads files from a user's local folders, pulls live data from websites, and merges the two into one deliverable. A typical case is a chart that sets quarterly revenue, taken from board decks, against GDP growth and inflation, taken from FRED, a website of economic data.

Two channels carry the inputs when a task is started from the Claude Desktop app. Local files are read through the app itself, and this access holds while the app is open. Websites are reached through Claude in Chrome, the connector that lets Claude work in the user's browser.

On the file side, the user points Claude at a folder of PowerPoint board decks. Claude extracts figures such as quarterly revenue directly from each deck. The decks need no preparation, so the user does not have to collect the revenue lines into a separate file before starting.

On the web side, Claude uses the Claude in Chrome connector to open FRED in a new browser tab. It pulls the economic indicators, such as GDP growth and inflation measured by the consumer price index (CPI), straight from the site.

With revenue from the decks and indicators from FRED in the same conversation, Claude builds the comparison chart and its supporting analysis as one piece of work. A finance lead with four quarterly decks scattered in a folder can therefore ask a single question, how company growth compares with the broader economy, and name both sources in the same request.